`Effort.Low`, `Effort.Medium`, `Effort.High` and `Effort.Max` are effort values in Anthropic's C# SDK for the Claude API. One of them is assigned to the `Effort` property of `OutputConfig` on the request. Pairing that assignment with adaptive thinking, set through `ThinkingConfigAdaptive`, gives a developer control over the balance between cost and quality.

```csharp
Thinking = new ThinkingConfigAdaptive(),
OutputConfig = new OutputConfig { Effort = Effort.Medium },
```